Field surveyors for a solar installer join video check-ins from job sites where the signal comes and goes. Oluwaseun, who builds the company's web tool, wants to know whether a call has dropped or is trying to come back.

The Zoom Meeting SDK Web Client View reports this through the `onMeetingStatus` event, subscribed to with `ZoomMtg.inMeetingServiceListener`. According to the Zoom plugin's Client View skill, `data.status` is a number: 1 means connecting, 2 means connected, 3 means disconnected and 4 means reconnecting.

Because 3 and 4 are distinct values, his code can treat a reconnection attempt differently from a disconnect:

```javascript
ZoomMtg.inMeetingServiceListener('onMeetingStatus', (data) => {
  // status: 1=connecting, 2=connected, 3=disconnected, 4=reconnecting
  if (data.status === 4) console.log('Reconnecting');
  if (data.status === 3) console.log('Disconnected');
});
```